**Empty update blocks under default display settings**

A developer who leaves the thinking `display` setting unset on a model such as `claude-opus-5-5` or `claude-sonnet-5-6` can find `thinking` blocks with no text ahead of tool calls in a Claude API response. Such blocks can be progress updates, the beta feature that carries Claude's short notes about the call to come. They have no text because every model that supports progress updates defaults to `display: "omitted"`.